`autoModeEnabled` ("Allow Auto mode") is a boolean key for Claude Desktop on 3P, available since version 1.10628.0. It offers Auto mode, in which Claude decides which actions need approval. Unset, the mode is offered in Code only, and `true` adds it to the Claude tab. Unless the key is `false`, new Code sessions normally start in Auto mode. To check risky actions, Auto mode sends session details such as folder paths and a user name to the organization's provider, and a gateway must forward both the check and its result.

```json
{"autoModeEnabled": true}
```